**I assumed the Modify Your Claude Code Desktop by MakeBox plugin was just a bundle of theme settings with no code of its own. Is that right?**

No, it brings code along. The Claude marketplace listing for Modify Your Claude Code Desktop by MakeBox states: "This plugin is a mod: it loads its own code inside Claude Code." A mod, in this sense, is a plugin whose own code gets loaded within Claude Code. So although its purpose is visual, changing how Claude Code looks in the Claude desktop app through themes or a custom design, adding it means that the plugin's code is loaded inside Claude Code.